Chidi's Python release bot reports each delegated job to his team. One job was sent off to run in the cloud, and his code failed because it looked for `agentId`. He also wants to give teammates a link they can open.

Claude Code's `Agent` tool returns `status: "remote_launched"` for tasks dispatched to a cloud session. In the Python Agent SDK he reads that output from `UserMessage.tool_use_result`, and it has this shape:

```python
{
    "status": "remote_launched",
    "taskId": str,
    "sessionUrl": str,
    "description": str,
    "prompt": str,
    "outputFile": str,
}
```

This variant identifies the dispatched task with `taskId`. `sessionUrl` links to the cloud session, so that is the value to share. `description` is the task description, `prompt` is the prompt the agent runs, and `outputFile` is the file path where the agent's output is written. Chidi checks `status` first, since `"completed"` and `"async_launched"` carry different keys.